**What a claude.ai/u/ address points to**

An address shaped like `claude.ai/u/your-username`, with a chosen username in the final position, leads to a user's own page of shared artifacts on claude.ai. Anthropic gave this link format in its December 15, 2026 changelog. The page at that address is a Claude profile, a beta feature included with the Max and Ultra plans.